An immunologist normalizes his single-cell expression values early in every analysis out of habit. He now plans to train a deep learning model and wonders whether the normalized matrix will do as input. According to the scvi-tools skill in Anthropic's bio-research plugin, it will not: scvi-tools models require raw integer count data, and the skill marks this as a critical requirement.

The skill's approach is to copy the counts into a separate layer of the AnnData object, `adata`, before any normalization takes place, and then to tell the model to read from that layer:

```python
adata.layers["counts"] = adata.X.copy()  # Before normalization
scvi.model.SCVI.setup_anndata(adata, layer="counts")
```

Order matters here. The first line must run while `adata.X` still holds raw counts. The second line registers the `counts` layer with scVI through the `layer` argument, so the model works from the integer counts.